**Decision guide: which form of `agent` to pass when creating a Managed Agents session**

A session in Claude Managed Agents runs an agent, a stored and versioned configuration, inside an environment, a template for container provisioning. The `agent` parameter of session creation accepts three forms. The examples use the Python SDK, where sessions live under `client.beta.sessions`.

**Choose the string ID to run the newest configuration.** A plain ID resolves to the agent's latest version at the time the session is created.

```python
session = client.beta.sessions.create(
    agent=agent.id,
    environment_id=environment_id,
)
```

**Choose the `"type": "agent"` object for a known version.** The `version` value is an integer. Pinning suits reproducible runs and rollback after a system prompt regresses.

```python
session = client.beta.sessions.create(
    agent={"type": "agent", "id": agent.id, "version": agent.version},
    environment_id=environment_id,
)
```

**Choose `"type": "agent_with_overrides"` when one session needs something different.** Trying another model or granting an extra tool this way requires no new agent version. The object carries `id`, an optional `version`, and any of five fields: `model`, `system`, `tools`, `mcp_servers` and `skills`. Leaving out `version` selects the latest version, as the string form does.

| Need | Form |
|---|---|
| Follow the latest version | string ID |
| Stay on one version | `{"type": "agent", "id": ..., "version": ...}` |
| Change configuration for a single session | `"type": "agent_with_overrides"` |